**Q: I'm new to the S&P Global funding digest. When a big deal shows up, how does the slide know what the company actually does?**

In Step 4 of the funding-digest skill, part of S&P Global's partner-built plugin in the anthropics/financial-services GitHub repository, Claude is told to fetch a brief description of any company involved in a significant deal. A significant deal means a large round or a notable valuation shift. The call is:

```
get_company_summary_from_identifiers(identifiers=[notable_companies])
```

The description adds context to the narrative of the one-slide PowerPoint digest. The skill's own example of the resulting wording is "The company, an AI infrastructure startup founded in 2021, is expanding into...".